Only one effort setting ran into the 16,384-token cap per turn when Anthropic tested Claude Opus 5.5 on its SWE-bench Pro coding subset on September 19 to 20, 2026. Attempts at `low`, `medium`, and `high` were never cut off, but two at the remaining setting were. That setting gained roughly 1.4 points over `high` while costing 2.5 times as much, a result that rests on one run. It was `xhigh`.